**Q: I'm new to administering Claude Enterprise. Which permission lets someone with a custom role look at our default model setting? I don't see one called "Models."**

The one you want is Identity & Access. On Claude Enterprise plans, that admin permission, at View or Manage, unlocks three pages in organization settings: Groups, Roles, and Models. The Models page is where the default model and model access live.

Pick the level carefully. View gives read-only access to these pages. Manage lets the role create and edit groups and roles, including its own role definition, so members holding it can expand their own access. Reserve "Can manage" for trusted security and IT administrators. The permission takes effect only for members whose role is set to "Custom."